An architecture studio's developer is building a tool that critiques floor plans. She wants Claude Fable 5.2 for it, and the studio prefers that any records of the traffic live in the cloud account it already runs rather than with the model vendor.

Enterprise Frontier Safeguards (EFS) fits both wishes. EFS, which is in beta, is Zero Data Retention (ZDR) for eligible organizations that use Claude's most capable models, Claude Fable 5.2 among them. Anthropic doesn't retain the prompts or the responses. Sealed Safety Data, meaning prompts, responses, and model reasoning encrypted in Anthropic's format, is written to storage that the studio owns.

The studio has to be eligible and has to supply its own bucket. Its staff also become the reviewers of Safety Cases, the flagged cases that automated safety monitoring finds.